**Q: Our research org has had its own encryption key attached for ages, and it shares a parent with our product org. Safe to say both have Access Transparency?**

Neither assumption is safe. Access Transparency is the record of human access to your covered content by Anthropic personnel.

For the product org: attaching a customer-managed encryption key (CMEK) in one organization doesn't turn on Access Transparency for other organizations under the same parent organization. The research org's key does nothing for it.

For the research org: if an organization already has a key attached, Access Transparency might not be on. An attached key isn't proof. To find out, contact your Anthropic account representative, who can check its status.